Oskar's build tool prints a directory of plugin files whose contents change whenever the tool is upgraded. He has been reinstalling the plugin by hand each morning so that Claude Code won't use a stale copy.

His plugin has a `command` source: its marketplace entry names a command, and Claude Code installs the directory that the command prints. That directory reflects the tool's state when the command ran, so these plugins don't wait for the auto-update pass. Claude Code runs the command again:

* Every time you install or update the plugin
* Once per session for each enabled command-sourced plugin, in the background, shortly after the session starts
* At startup or on `/reload-plugins`, when an enabled plugin's installed version is missing from the plugin cache

Oskar can drop the morning ritual, unless he sets `CLAUDE_CODE_DISABLE_NONESSENTIAL_TRAFFIC`, which skips the two background runs.